A support-tools engineer wants her help-desk app to show a "reconnecting" banner when an embedded video call drops, refresh the roster as people come and go, and stop listening when the panel closes.

Her app uses Component View, the embeddable mode of the Zoom Meeting SDK for Web, where `client.on(event, handler)` subscribes and `client.off(event, handler)` unsubscribes. The zoom-meeting-sdk-web skill in the Zoom plugin of Anthropic's knowledge-work-plugins repository lists these events. 'connection-change' reports `payload.state` as 'Connecting', 'Connected', 'Reconnecting' or 'Closed', which covers the banner. 'user-added', 'user-removed' and 'user-updated' cover the roster. 'active-speaker' and 'video-active-change' report the active speaker and the video state.

```javascript
const handler = (payload) => {
  console.log('Connection:', payload.state);
};
client.on('connection-change', handler);

client.on('user-added', (payload) => {
  console.log('Users added:', payload);
});

// Unsubscribe
client.off('connection-change', handler);
```